To catch call sites missed while upgrading Claude API code in Python from SDK 0.x to 1.x, install `anthropic` 1.x and let static analysis compare the code against it. This works well because the upgrade consists almost entirely of mechanical edits, nearly all of which show up in type checking once the new version is in the environment. Compare the reported problems with your own list of locations to change. The tools suited to this job are type checkers such as `mypy` and `pyright`.